Versine, a Claude marketplace plugin for money between friends, exposes a group of tools for paying and requesting. The paying side has `settle_up` and `settle_up_group`. For requests there are `ask_to_settle` and `ask_to_settle_group`, along with `cancel_request` and `get_request_approval`. The Versine listing says that money leaves the account only after the user approves it with a passkey in the Versine app.